An accountant who advises a small bakery is curious about the path a supplier bill takes once the owner gives it to Claude. She wants to know who reads the bill, and whether the sums are checked by anything other than the AI before the entry is filed.

The bakery uses the Taokeh connector, which links Claude to one company in Taokeh, accounting software for Malaysian small businesses. The work is split in two. Claude reads the documents. Taokeh's server then handles what Claude sends, and according to Taokeh's listing in the Claude marketplace, that server never calls a language model on connector requests.

The server does three things, as the listing describes them: it checks the fields Claude sends, recomputes the arithmetic and files the draft. The draft stays pending until someone at the bakery checks it against the original bill and approves it in Taokeh.